**What number should I start from when picking a new cap for a Claude Managed Agents session that has paused on budget?**

Start from the session's reported `usage.list_cost`, not from the old `max_list_cost`. The request that crosses a cap is allowed to finish, so at a pause the consumed cost usually sits a fraction past the old value. A new cap has to be strictly greater than the list cost consumed so far; anything equal or lower gets a 400: `budget.max_list_cost must be greater than the session's consumed list cost`. Take `usage.list_cost` and add the allowance you want, remembering that the budget amount is an integer string in cents. The same rule governs reductions: a cap may go up or down, as long as it exceeds what has been consumed.